During festival week, a film festival's scheduling tool keeps rejecting a volunteer's save with `409` and `memory_precondition_failed_error`. Pressing save again sends the identical request and fails the same way.

The tool edits a memory, a text file in a Claude Managed Agents memory store (public beta; the SDK sets the `agent-memory-2026-07-22` header). Its `memories.update` call includes a `content_sha256` precondition, and this error means that the supplied hash does not match the memory's current state. Resending the old hash does not address that. The recovery is to read the memory again, reapply the edit to the fresh text and retry with the fresh hash. In Python:

```python
fresh = client.beta.memory_stores.memories.retrieve(mem.id, memory_store_id=store.id)

client.beta.memory_stores.memories.update(
    fresh.id,
    memory_store_id=store.id,
    content=fresh.content + "\nScreen 2 opens at 10:00.",
    precondition={"type": "content_sha256", "content_sha256": fresh.content_sha256},
)
```

The other `409`, `memory_path_conflict_error`, is unrelated and signals an occupied path.